**Comparison: SendToAll and SendToUser in the Zoom Video SDK Windows example**

The "Command Channel" page in the Zoom plugin (`partner-built/zoom-plugin` in Anthropic's knowledge-work-plugins GitHub repository) provides complete working C++ for custom command messaging between participants in the Zoom Video SDK for Windows. It cites `VSDK_CommandChannel`, in the zoom/videosdk-windows-rawdata-sample repository on GitHub, as the official sample.

Its `CommandHandler` class, which includes `zoom_video_sdk_interface.h` and uses `USING_ZOOM_VIDEO_SDK_NAMESPACE`, has two sending methods. The rest of its interface is `IsConnected`, `OnCommandReceived`, `OnConnectResult` and `SetMessageHandler`, the last taking a `std::function<void(IZoomVideoSDKUser*, const std::wstring&)>`. In the table, `m_cmdChannel` is the handler's `IZoomVideoSDKCmdChannel*`.

| | `SendToAll` | `SendToUser` |
|---|---|---|
| Recipients | All participants | One participant |
| Parameters | `const std::wstring& command` | `IZoomVideoSDKUser* user, const std::wstring& command` |
| SDK call | `m_cmdChannel->sendCommand(nullptr, command.c_str())` | `m_cmdChannel->sendCommand(user, command.c_str())` |
| Null user | Passed on purpose to broadcast | Returns false before sending |
| Channel still null | Prints "Command channel not available", returns false | Returns false |

Both methods rest on the same SDK function, and the first argument of `sendCommand` decides who receives the command. They also treat the outcome identically. The call yields a `ZoomVideoSDKErrors` value, and only `ZoomVideoSDKErrors_Success` leads to a return value of true. Any other value produces this failure path in both methods:

```cpp
std::cout << "Send failed: " << err << std::endl;
return false;
```